Marcus configured Claude Code to call a notes tool on his MCP server whenever a session begins. Nothing happens at launch, and resuming with `--continue` or `--resume` makes no difference. His server's logs show no request at all.

He used an `mcp_tool` hook, which calls a tool on a configured MCP server, on the `SessionStart` event. At launch, including with those two flags, `SessionStart` fires before the session's MCP servers are available to hooks, and so does every `Setup` event. Claude Code skips `mcp_tool` hooks on them without calling the tool. The debug log confirms it:

```text
mcp_tool hooks are not available for the 'SessionStart' hook event (no MCP client context)
```

For a `Setup` hook, the same message names `Setup`. Marcus moves the launch-time work to a `type: "command"` hook on `SessionStart`.